**I tried passing `"vault_id": "vlt_abc123"` when creating my agent in Claude Managed Agents. Is that the right field?**

Two things need changing: the field and the request. The field is `vault_ids`, in the plural, and it takes an array of vault IDs. It belongs in the body of `POST https://api.anthropic.com/v1/sessions`, the call that starts a session (beta header `managed-agents-2026-04-01`), rather than in the agent:

```json
{
  "agent": "agent_abc123",
  "environment_id": "env_abc123",
  "async_tools": { "type": "enabled" },
  "vault_ids": ["vlt_abc123"]
}
```

A vault stores credentials. The one you attach here contains the credentials for the URL of the MCP server that the session's agent declared in its `mcp_servers` list. With a single vault, you still write an array, holding one ID.